A hospital cafeteria's IT coordinator keeps an inventory of every tool that connected software brings with it. Before the catering team links an AI assistant to its MotherDuck data warehouse, she wants to record which tools run queries and what else appears beside them.

She finds the answer on the listing for the MotherDuck integration in the Claude marketplace. It shows two query tools, one named `query` and another named `query_rw`, and it also shows a tool called `ask_docs_question`. In the listing's order, the three appear together:

```
query
ask_docs_question
query_rw
```

The listing gives these names without describing each tool, so her inventory records two separate query entries under their exact names, plus `ask_docs_question`, among the fifteen tools of the integration.